**What does the sample prep document in the Claude for Financial Advisors plugin end with?**

The sample is `miller-demo.md`, a reference file for the plugin's `/onboarding` skill, stored at `skills/onboarding/references/miller-demo.md` in Anthropic's `claude-for-financial-advisors` GitHub repository. It shows what the `/pre-meeting` skill, which builds a client review prep document, produces for a household once an advisor's systems are connected. Its clients, Jordan and Casey Miller, are fictional, and every name, figure and date in the file is illustrative.

The last three sections are "6. Proposed Agenda", which carries a "(45 min)" label, "7. Talking Points & Anticipated Questions" and "8. Action Items Draft". They follow five earlier numbered sections that run from the client snapshot to planning opportunities.